**Q: Is there a specific 403 code I should handle when adding Workspace members via the Claude API?**

Yes. The Create Workspace Member endpoint of the Claude API, `POST /v1/organizations/workspaces/{workspace_id}/members`, can return the error code `sandbox_egress_restricted` with HTTP status 403. You find that string in the response body as the value of `error.details.error_code`.

It is one of two codes listed for this endpoint. The other is `workspace_member_limit_exceeded`, which comes with HTTP status 400 and means the Workspace has reached the member limit that Anthropic set for it. Any method, this one included, can also return the Claude API's general HTTP errors, so read the error code rather than relying only on the status.